**Q: The numbers in my claude-api skill eval are right. Can the Summary chart in the full viewer still mislead someone?**

Yes, through two rendering bugs. The first concerns the y-axis, whose ticks should be short, readable numbers. A tick such as `6.838607594936709` means a formatter is missing.

The second concerns direction. Latency, cost and error rate are lower-is-better metrics, and the chart should read that way. If the chart or its colour scale treats one of them as higher-is-better, the reader's first impression is backwards: a drop in error rate looks like a regression. Open `report.html` yourself and check both the ticks and the direction of each metric before anyone else sees it, then fix what's wrong and rebuild.